An owner who agreed to file bills has not agreed to move USD 22,000. Filing and paying are two decisions, so Claude is directed to stage bills as unpaid, report separately which ones are due or discountable that week, and ask whether to build the payment run. The rule comes from the ap-processor skill in Anthropic's Small Business plugin, which says that getting this wrong once ends the trust relationship that makes the rest of the plugin useful.